**Architecture of the Zoom Meeting SDK for Windows, as one skill describes it**

The Zoom Meeting SDK for Windows has a consistent architecture in the view of the zoom-meeting-sdk-windows skill, part of the partner-built Zoom plugin. Every feature follows the same 3-step pattern: get a controller, implement an event listener, then register and use. Controllers are singletons, and event listeners use the observer pattern. The skill holds that a developer who has learned the pattern once can implement any feature.